Graduate students want a lab assistant that crunches instrument readings, runs shell commands in a project folder, fixes configuration files and recalls last week's calibration notes.

The Messages API has a tool for each job. The code execution tool lets Claude run Python and Bash code in a sandboxed container, which suits the analysis. The bash tool lets Claude request shell commands, which run in a bash session that keeps its state between commands. The text editor tool, defined by Anthropic, lets Claude view, create and edit text files such as the configuration.

For the calibration notes, the memory tool lets Claude store and read information across conversations in a directory of memory files. Its SDK helpers handle the tool's interface and the tool-use loop, so the lab's code supplies only the storage.